Fast finishers in a ninth-grade English class drift off task, and their teacher wants something worthwhile ready that is the same for every group. The ELA plan of the `k12-lesson-differentiation` skill (repository anthropics/k12-teacher-skills) handles this in its Anchor Activity section. The anchor activity is the student-facing task printed under "If you finish early" on every student material. The teacher plan pulls it from the shared content with this reference:

```
from_shared: anchor_activity
```

Because the three worksheets use the same reference, the teacher reads exactly the task that Groups A, B and C have in front of them. The section then adds one teacher-only line, which says when to deploy the activity and why it requires genuine ELA thinking. That line stays off the worksheets, which carry no teacher notes or rationale.